# Questions from a new admin about Claude Console Workspace settings

A Workspace is a space within a Claude Console organization that holds API resources for a particular use case. These questions often come up after inheriting one.

*The Workspace has a misleading name. Can I fix it?*
Yes, unless it is the default Workspace. Click the ellipsis beside it in the Workspaces list, choose "Edit details," change the Workspace Name or the Color, and click "Save."

*Where do its rate limits live?*
On the Rate limits page, platform.claude.com/usage/limits. Pick the Workspace in the dropdown menu and use "Edit" to set a limit for each model tier and limit type. Saving the Edit workspace rate limits modal for a model with every field blank resets it to the organization rate limit.

*Does a Workspace rate limit replace the organization's?*
No. Each request is checked against all applicable limiters at both levels, so Organization limits apply even when the Workspace has none set.

*Can I get an email about spending?*
Select the Workspace at platform.claude.com/settings/workspaces, click "Spend limits," and choose "+ Add notification" under Email notification. You pick the amount of Workspace spend that triggers the message.

*Why does one key work here only, while another works in several Workspaces?*
They differ in scope. A Workspace key, which is legacy, works only where it was created. A personal or service account key is scoped to one Workspace or to the organization, and the organization scope works in several Workspaces.